**Method-specific flags in the MCP Inspector CLI**

Method-specific flags such as `--tool-name`, `--uri`, `--cursor`, `--event-name` and `--log-level` apply only to the methods that take them in the MCP Inspector CLI client. Giving one to any other method is a usage error with exit code `1`, and the error names the methods the flag belongs to. Nothing is silently ignored, so this command fails rather than returning the first page every time:

```bash
mcp-inspector --cli node build/index.js --cursor abc --method tools/list
```